Handed a temporary token by a separate credential-holding process, the Python worker behind a karaoke app's song-intro writer needs somewhere to put it, and the developer is hunting for a special token argument. There is no need for one: on Claude Platform on AWS, a short-term API key goes into `api_key`, the same option that takes a key generated in the AWS Console.

AWS's Python token-generator library creates the token from AWS credentials, and the beta `AnthropicAWS` client accepts it:

```python
from token_generator_for_aws_external_anthropic import TokenGenerator
from anthropic import AnthropicAWS

token = TokenGenerator(region="us-west-2").get_token()

client = AnthropicAWS(api_key=token, aws_region="us-west-2")
```

In the karaoke app, the `TokenGenerator` line runs in the process that holds AWS credentials, and the worker runs the last line with the token it receives. The SDK does not refresh the token, so expiry calls for a new token and a new client.